Two accounts for the same person can appear in a product that offers the signing in with Claude beta when its website and its MCP connector sign people in through separate apps. The product finds accounts by the user identifier, `sub`, and that identifier differs from one app to another. Developers avoid the split by using a single OAuth app in the Claude Console for the product and the connector together.